Multi-turn chat with Claude from Rust works by growing the request parameters. Send them by reference, append the reply that came back, append the next user message, and send the longer parameters to the Claude API.

```rust
let reply = client.messages().create(&params).await?;
let params = params
    .add_message(reply)
    .add_message(MessageParam::user("Give an example."));
let reply = client.messages().create(&params).await?;
```

The reply can be passed in directly. The method in the Anthropic Rust SDK (beta) that does the appending is `add_message()`.